Two tables show a founder what a Claude Managed Agents build has produced. The first lists every existing primitive, such as a Session or Deployment, by emoji, plain description, setting, live ID and the overview-page card that displays it, and ends with muted rows that send deliberately unused primitives to NEXT-DIRECTIONS. The second is the run log: run, rubric version, verdict, one-line note. Together they make up the "Here's what you built" step of the `wrap-up` skill in the GitHub repository anthropics/launch-your-agent.